"Automatically approve" mode and scheduled tasks handle the Microsoft 365 connector's Teams write tools differently from ordinary confirmation. If an admin sets one of these tools to Always allow, Claude may use it without asking anyone first. This applies in "Automatically approve" mode and in some scheduled tasks, for example a cloud scheduled task set to "Automatically approve" or a Claude Code routine.